**`messages.1.content.0` and how the Claude API counts messages**

`messages.1.content.0` is an example of the position that opens the Claude API's 400 error for a thinking block bound to a different conversation. The message number isn't always your array index, and it can be lower. The error treats a `role: "system"` message as part of the message ahead of it, and does the same with a second consecutive message of one role. Entries in `input_transformations`, the response array listing blocks the API dropped under the beta `"drop_block"` setting, work differently: their `path` gives each message its own count.